**Questions and answers: three shortcuts the ap-processor skill rules out**

The ap-processor skill, part of Anthropic's small-business plugin, follows written rules for coding vendor bills, meaning the assignment of each bill to an account, class and job. Three convenient shortcuts are ruled out.

*An invoice covers three jobs and nobody has said how to divide it. Why not give each job a third?*

The rules tell Claude not to spread a multi-job invoice evenly as a default. They describe an even split across three jobs as "a fabricated allocation that will show up later as a margin number nobody can explain."

*The business paid a vendor in advance. Can that payment be booked as an expense?*

No. A deposit or prepayment to a vendor is coded as prepaid or vendor deposit. According to the rules, expensing a deposit causes two errors: it understates the month, and it double-counts on delivery.

*The rent arrives every period and always goes to the same account. Can Claude treat it as approved for payment?*

Only the coding is automatic. Recurring vendors such as rent, insurance and the phone bill code themselves reliably, and the rules say they should, but they do not approve themselves for payment. The fact that a bill recurs tells Claude which account it belongs in. It does not count as the owner's consent to spend.